**`claude.ai/admin-settings/data-privacy-controls` for Claude Enterprise CMEK**

`https://claude.ai/admin-settings/data-privacy-controls` opens the **Data and privacy** page under **Organization settings**, where Claude Enterprise sets up customer-managed encryption keys (CMEK). Find **Encryption keys** and click **Add key**. Provide a **Display name**, select **Azure Key Vault**, tick the checkbox confirming you have read the CMEK documentation, and click **Continue**. Then fill in the key details and click **Add**. The addition can't be undone, and the organization can hold only one key.